The **Test users** list in the Claude Console controls who can sign in to a Sign in with Claude app (beta) while it's in testing. Removing an address from the list doesn't necessarily cut off tokens that were already issued. Any tokens that your app holds for that person might go on working until they expire.